A volunteer maintaining a neighborhood association's website added code to count residents as they arrive at the monthly video meeting. The counter stays at zero. He typed the event name from memory, with a capital letter at the start.

That capital is the problem. In the Zoom Meeting SDK Web, event names passed to `ZoomMtg.inMeetingServiceListener` are case-sensitive, and a wrong name means the callback never triggers. The troubleshooting guide in the partner-built Zoom plugin shows one correct form and two wrong ones:

```javascript
'onUserJoin'  // Correct
'OnUserJoin'  // Wrong
'on-user-join' // Wrong
```

Neither the leading capital nor the hyphenated, all-lowercase version works. His fix is to register the listener with the exact spelling:

```javascript
ZoomMtg.inMeetingServiceListener('onUserJoin', callback);
```